**I read that only the per-user reports in the Claude Enterprise Analytics API went legacy, so our `usage_report` job is unaffected. Right?**

That's mistaken: `usage_report` was on the list too. On October 29, 2026, Anthropic designated four endpoints of the Claude Enterprise Analytics API as legacy: `usage_report`, `cost_report`, `user_usage_report` and `user_cost_report`. All four remained supported, so the announcement didn't break your job.

The beta Usage and Cost Analytics API launched that day, and two separate migration guides were provided. Yours is "Migrate from the Claude Enterprise usage and cost reports." The other, "Migrate from the Usage and Cost API," covers integrations built on the Usage and Cost API, which also became legacy on October 29 while staying supported.